The Slop Test of the outreach-composer skill, part of Anthropic's small-business plugin, pairs some filler phrases with plainer wording. "At your earliest convenience" becomes "when you get a chance," and "I'd love to," which usually means "I want to," should say exactly that. The file also cuts "just following up" and "just bumping this," since they say the follow-up has no content, and it treats "let me know if you have any questions" as a filler closer to be replaced by a real ask.